**Taking a Claude Tag Bundle off a Slack channel or workspace**

To end a Claude Tag Bundle's attachment to a Slack channel or a Slack workspace, a caller sends a DELETE request to `/v1/organizations/claude_tag/bundles/{bundle_id}/targets/{target_id}` in the beta organization API. Here `target_id` identifies the Bundle Target, the object that represents the attachment. A caller who repeats the request for something already detached receives a 404. The endpoint's name is Detach Bundle.